Letting clients choose a model raises the possibility that a caller requests one the developer never intended to make available. The road trip planner quickstart in anthropics/claude-quickstarts prevents that by validating the per-session `model` override ahead of the `sessions.create` call that starts a Managed Agents session. Only a model that appears among the picker's choices passes. Those choices, and therefore the allowed values, are the list kept in `src/lib/models.ts`.